A crossword-solving helper began keeping its long sessions on the server last week. Most requests succeed, but one code path always fails with a 400, and the developer has been commenting out options one by one to find the culprit.

The error body can shorten that search. The helper uses message threads, a Claude Messages API beta (header `message-threads-2026-08-12`). When a request with `thread` includes something threads can't take, the 400 may have `error_code` `thread_unsupported_request`. In that error, `error.details.unsupported` names the feature when the field is present. It isn't always there, so logging code should allow for its absence.

The developer then chooses: remove the feature and keep the thread, or keep the feature and send the request without `thread`, carrying the full conversation. One known trigger is a fifth `cache_control` breakpoint, since a request with `thread` can carry at most 4.